**"Disconnect" for a personal Microsoft account**

"Disconnect" ends Claude's access to a personal Microsoft account linked through the Microsoft 365 connector. Find Microsoft 365 in your connected services and click "Disconnect." From then on Claude no longer reads or changes anything in that account. The permission you granted Claude is separate, though: it remains active in your Microsoft account until you remove it there.